A travel booking service lets an agent reserve hotel rooms, and a reservation call is waiting for approval. The customer types "yes, go ahead" in the chat, the app forwards the text, and the call keeps waiting. Another customer types "stop", and the developer assumes that the work is now over.

Both assumptions are wrong for a Claude Managed Agents session with async tools (beta, header `managed-agents-2026-04-01`). A `user.message` event doesn't allow or deny a tool call, so the waiting reservation still needs the client's confirmation. A message also doesn't close a call or end a script, except after some stops. The agent may choose to end a script when a message asks it to, but it might not. When a script must end, the app sends a `user.interrupt` event.